OpenAI-format routes on the LiteLLM gateway, such as `/chat/completions`, don't pass along the empty events that the Claude API streams to keep a connection open during thinking. Long thinking can therefore end in a timeout, whether or not the app shows summaries. One fix is enough. The client's timeout can be raised, requests can go to LiteLLM's `/v1/messages` route, or a LiteLLM proxy can set `sse_keepalive_ping_interval_seconds` to `15` under `litellm_settings` in its configuration file.